Before filing, an accounting practice may want to confirm that a client's PAYE, dividends, DLA and entertainment accounts have the correct configuration. Claude can verify these critical accounts through the data health features of the Dext connector, a read-only link to the Dext bookkeeping platform. The same features let a user go over workflow checks and see active insights arranged by severity.